An hour into a Claude Code session, a student named Yuki can't remember which of two sorting approaches Claude recommended earlier. She wants a quick reminder without cluttering the conversation, and she is thinking of sending a helper off to find out.

The `/btw` command fits better than a subagent, which is a helper that works in its own separate context. `/btw` is meant for a question about something already in the conversation, and its answer isn't added to history. Yuki uses `/btw` to ask which approach was recommended, reads the reply, and continues her work.

The limit is that `/btw` has no tool access. It can't run her tests or open a file to look something up, so a question that needs those steps goes to the main conversation or to a subagent.